Learners using a desktop language app capture their screen, and Claude finds an unfamiliar word in the capture. The app must both save a snippet from the screenshot file and draw a highlight on the live screen, and its developer maintains two tangled conversion routines.

One normalized point serves both. Divide the pixel coordinates from the Claude API by the size Claude resized the screenshot to, giving values in [0, 1]. Multiply those by the width and height of whatever surface you act on: the original image, a full-resolution scan, or a screen. On HiDPI displays, where screenshot pixels differ from the logical coordinates used for drawing and pointing, also divide by the display scale factor. In Python:

```python
px, py = rel_x * screenshot_width, rel_y * screenshot_height  # snippet
sx, sy = px / scale_factor, py / scale_factor                 # HiDPI screen
```